**Making an embedded interface look like part of Claude**

To feel native beside Claude's own UI, an interface shown in the conversation should reuse only a few corner radii and only a few border thicknesses. To stay readable, it should group related items logically, leave generous padding, and weigh how much information it packs in against how easily that information reads, adjusting as the viewport changes. Claude's design guidelines for MCP Apps give this advice under the headings Borders and Spacing.